Claude Platform on AWS lets identity and access management (IAM) policies do the separating in a multi-tenant product that gives every customer its own workspace: each IAM principal can be limited to a single customer's workspace. That protection has a gap in the Claude Console, where a session spans the whole organization and some pages bypass IAM checks. Claude Models on Google Cloud (Anthropic managed) works another way. IAM roles there apply to every workspace in the Google Cloud project, so keeping customers apart comes down to the application sending the correct workspace ID.